A data analyst named Tomasz has Claude Code tidying CSV import scripts in his terminal, with actions approved automatically. The work seems to pause, and the spinner shows `Auto mode check unavailable` with numbers counting down. He suspects a hang.

It is a deliberate wait. Auto mode relies on server-side classifier review of each action, and when no usable verdict comes back, Claude Code issues a `gave no verdict` denial. Ahead of some of those denials, not all of them, Claude Code holds off so that Claude's next attempt doesn't come immediately afterward. The countdown in an interactive session displays that delay.

Tomasz can let the countdown finish, or he can press `Esc`, which interrupts the turn. He doesn't have to guess about retrying on Claude's behalf, because the remainder of the denial message tells Claude whether a single retry can help.